**We already restrict workspace folders and local MCP servers in Claude Desktop 3P. Will plugins on SSH hosts and in WSL still update by themselves?**

Under those restrictions, no. Claude Desktop on third-party (3P) doesn't enable automatic plugin updates on SSH hosts or in WSL when restrictions such as these are in force:

* `allowedWorkspaceFolders`
* `blockReadsOutsideWorkingDirectories`
* `allowedPluginMcpServers`
* `isLocalDevMcpEnabled` set to `false`

Otherwise, Claude Code updates plugins on Linux or macOS SSH hosts and in WSL from Claude Desktop 20.3155.0, or 19.39161.0 with the Enterprise Admin Console. A plugin updated in a local Code session can still reach an SSH host, since Claude Desktop copies the device's enabled plugins there when an SSH session starts.